# Background mode and Full control mode compared

Computer use is the feature that lets Claude operate apps on a computer by clicking, typing, and opening programs. On September 2, 2026, Anthropic announced a second way of running it, called Background mode, and gave the earlier behavior a name of its own, Full control mode.

| | Full control mode | Background mode |
|---|---|---|
| History | How computer use worked before September 2, 2026 | Announced in beta on September 2, 2026 |
| Effect on the user's Mac | Claude takes over the screen, mouse, and keyboard | Claude clicks, types, and opens apps while the user keeps working in another window |

The difference that matters in daily work is who holds the machine. Under the earlier arrangement, the screen, the mouse, and the keyboard went to Claude. With Background mode, Claude uses Mac apps behind the scenes, and the person continues in a window of their own.

Background mode operates in two Anthropic products, Claude Cowork and Claude Code. At its announcement it was a beta feature on the Pro and Max plans.

The launch also changed the setting for some existing users. Anyone who was already using computer use on macOS 15 or later was moved to Background mode. Everyone else enables it in the Claude Desktop app, under Settings > General > Computer use.